**Cleanup script runs the connector block delete twice. Second call gives 404. Why?**

That is the expected result. The Claude API's Delete Connector Request Block endpoint, `DELETE /v1/organizations/connector_request_blocks/{directory_connector_id}`, answers `404` whenever the connector is not blocked. Your first call removed the organization's block on that directory connector, so the second call found no block to delete. A connector that was never blocked produces the same status.

Be careful about treating every `404` as "already unblocked", though. This endpoint belongs to the beta Connectors API for Claude Enterprise organizations, and a request that omits the header `anthropic-beta: ce-connectors-2026-09-16` also gets `404`. Confirm that your script sends that header on both calls.